Video quality reverts to standard definition when a third participant turns video on, which is flagged as the key limitation of HD in the Zoom Meeting SDK for Web. Alongside that warning come tiers based on meeting size: adaptive resolution for larger meetings, a maximum of 720p for small groups (2-4), and a maximum of 1080p for 1:1 calls. Both the tiers and the limitation are stated in the Meeting SDK web reference of the Zoom plugin for Claude.